Counting how often a backup model stepped in needs one dependable marker per response. On the Claude API, with the server-side fallback beta (which hands a refused request to another model), two kinds of turn have to be told apart. If the requested model answered by itself, `content` contains no `fallback` blocks and the iterations list shows no fallback attempt. If a fallback model ran, `usage.iterations` includes an entry whose type is `fallback_message`, and that entry is the marker to test for. The author of the returned message is given separately, in the top-level `model`.